**Kubernetes newbie here. I started a session on self-hosted Claude Managed Agents. How do I see which node its sandbox landed on and which runtime it got?**

One command shows both, once the session has started a sandbox:

```bash
kubectl -n cma get pods -l anthropic.com/role=sandbox \
  -o custom-columns=NAME:.metadata.name,RUNTIME:.spec.runtimeClassName,NODE:.spec.nodeName
```

It lists the sandbox pods in the `cma` namespace in three columns. If you set up `runc`, the standard container runtime, correctly, the session's pod has `runc` under `RUNTIME`. Under `NODE` you should find one of your sandbox nodes, meaning those you gave the label `cma.anthropic.com/sandbox-node=true` and the matching `NoSchedule` taint. You can also run `kubectl get runtimeclass runc`, which should show `runc` as the handler.